How can a scientist get AI help analyzing sensitive data while keeping the data itself unshared? How can they request an answer that exposes its code, assumptions and sources so that it can be checked? And after delegating an entire workflow, how do they test whether the outcome deserves trust? These three skills are what a learner should be able to do by the end of the Claude Academy course AI Fluency for Scientists, which is in beta.